Spring cleanup on a beekeeping-advice app turns up three leftovers: an agent someone tweaked in the Claude Console, an old agent whose file was deleted, and a skill loaded from a GitHub URL that hasn't picked up newer commits. By default `ant apply` (CLI 1.30.0 or later) refuses the first, leaves the second in place with a warning, and holds the third at the commit saved in the lockfile, `claude-lock.json`.

Each default has its own override:

```bash
ant apply --force .    # apply despite outside changes
ant apply --prune .    # remove resources no file declares
ant apply --upgrade .  # re-resolve GitHub-URL skills
```

`--force` proceeds when a resource was changed, archived or deleted outside the files. It overwrites other people's edits, so check for those first. `--prune` archives lockfile resources that no longer have a file, except skills, which it deletes.